A bird-survey platform has an agent that sometimes asks one colleague for a habitat summary and sometimes launches a mass job over hundreds of field reports. The volunteers' screen should list the first kind by name and fold the second kind into a single group. Guessing from agent names proved unreliable.

Claude Managed Agents (beta) marks the difference when the thread is created. A dynamic workflow run handles work with many pieces across its own threads. The `session.thread_created` event on the session stream carries `workflow_run_id` next to `session_thread_id` and `agent_name`. For a workflow run's thread the field holds that run's id, and for any other thread it is `null`.

```python
def group_for(workflow_run_id, agent_name):
    if workflow_run_id is None:
        return agent_name
    return f"Run {workflow_run_id}"
```

Threads that share an id belong to the same run.